Bringing more of Splice's capabilities into users' workflows is the stated purpose of additions that Splice says are coming. On its Claude marketplace page, the company writes that further tools will arrive over time, beyond the discovery and ideation tools it describes for music creators. The product set to receive them is the Splice MCP Server.